**When our automation approves connector requests or sets blocks, what trail does it leave, and which scope lets me read it?**

Writes to connector requests and blocks through the Admin API's Connectors API are recorded in the Activity Feed, the Compliance API's event log. The activity lands in the organization of the key that made the write, and the key is shown as an `api_actor`. Two kinds of call produce nothing: reads, and writes that leave the state unchanged.

To read the feed, use a key with either `read:compliance_activities` or `read:org_audit`. The writes themselves are made with an Enterprise Admin API key holding the write scope for connector requests. The Connectors API is in beta for Claude Enterprise and unavailable to organizations with HIPAA readiness enabled.